**Question (skeptical):** Only our employees chat with the agent. Its tools read support tickets and CI build logs through the Claude Messages API. With trusted users, where would an attack come from?

**Answer:** From the text that your tools return. Tool output can carry content that you don't control, such as a ticket, an email, a build log or a fetched page. Someone who can influence that content might embed instructions that try to redirect Claude, without ever typing into your chat. The name for this is indirect prompt injection.

Any tool can be the carrier. If you also use async tools, where a slow call is answered with `status: "running"` and its result follows later, the chance of fake text passing as a result goes up.